**Replaying a turn that two models wrote**

Say a Claude API stream delivers text from the requested model, that model refuses, and another model finishes the answer. When the application sends this assistant turn back, `text` from both models stays, and so does every block after the final handover. This mid-stream case is the only one where the turn needs changes, because only then do blocks sit before the last handover marker. In server-side fallback (beta), that marker is the `fallback` block, and each one must remain where it appeared.